Gateways are a key way to deploy Model Context Protocol (MCP) interceptors, the planned components that validate or transform context, and the transport determines how the intercepted messages are delivered. Each dependency calls for coordination. Gateway-based patterns, routing, policy, and observability are shared with the Gateways IG, while transport-level interception points are worked out with the Transports WG. The group on the other side of both relationships is the MCP Interceptors Working Group.